**Q: I've spent years on the sell side, where the job is predicting what the buyer will find rather than reading someone else's data room. Does the corporate-legal plugin recognize that distinction?**

It does. The plugin's cold-start-interview skill, in Anthropic's claude-for-legal repository, describes sell-side work as "anticipating the buyer's findings and managing information flow outward, not reviewing inbound documents." According to the skill, this shapes how the diligence-issue-extraction skill behaves when sell-side context is set.

If you work sell-side at all, the M&A module adds three questions. Who decides what goes in the data room? Do you prepare a disclosure memo or issues log anticipating what the buyer will flag? Who on the business side do you coordinate with to populate the data room, such as corp dev, the CFO or functional heads? Attorneys who don't work sell-side aren't asked these.